# Lab notebook: trying all four Python MCP helpers in an afternoon

**Goal.** See how the Anthropic Python SDK's client-side MCP helpers handle a local Model Context Protocol (MCP) server. The helpers convert MCP objects into Claude API objects while my process keeps the connection. I'm not using the MCP connector's `mcp_servers` parameter, which is intended for remote servers with a URL.

**Setup.** The `mcp` extra needs Python 3.10 or later, and one command installs it:

```bash
pip install "anthropic[mcp]"
```

**What the module offers.** All four functions are imported from `anthropic.lib.tools.mcp`:

- `async_mcp_tool(tool, mcp_client)` prepares an MCP tool for the tool runner.
- `mcp_message(message)` puts an MCP prompt message into Claude API message format.
- `mcp_resource_to_content(resource)` yields a content block.
- `mcp_resource_to_file(resource)` yields a file object for upload.

**Tools.** The tool runner, `client.beta.messages.tool_runner()`, handles tool execution automatically. Here `client` is an `AsyncAnthropic()` instance and `mcp_client` is an initialized `ClientSession` from the `mcp` package:

```python
from anthropic.lib.tools.mcp import async_mcp_tool, mcp_message

tools_result = await mcp_client.list_tools()
runner = client.beta.messages.tool_runner(
    model="claude-opus-5-6",
    max_tokens=1024,
    messages=[{"role": "user", "content": "List the tools you can call."}],
    tools=[async_mcp_tool(tool, mcp_client) for tool in tools_result.tools],
)
print(await runner.until_done())
```

**Prompts.** The message helper also works on one item, so it needs a loop as well:

```python
prompt = await mcp_client.get_prompt(name="my-prompt")
messages = [mcp_message(message) for message in prompt.messages]
```

**Resources.** After `mcp_client.read_resource()`, I pick a helper by destination: the content version to include the resource in a message, the file version to upload it.